Caching API reports without leaking data across accounts is the concern of one of the 12 skills in API Connections - Automations.app, a plugin in the Claude marketplace. The design it produces keeps the cache scoped and also covers retrieving fresh data, labeling results that are stale and invalidating cached results. The skill's name is `api-cache-and-freshness`.